**Usage and Cost Analytics API (beta): what Claude Enterprise integrations reuse**

The Usage and Cost Analytics API shares much with the legacy Claude Enterprise usage and cost reports. It accepts the same key and applies the same earliest date, 456-day lookback, 31-day span, cursor rules and organization-level rate limit. User `actor` fields, metric and amount fields and `data_refreshed_at` are unchanged. Filter and dimension names and values match too, with two exceptions: `user_ids[]` and the Claude Tag product value. Exactly one header is added:

```
anthropic-beta: analytics-usage-cost-2026-08-24
```